Employee-onboarding questions at a hotel chain go to Claude through Amazon Bedrock in one division and through Microsoft Foundry in another. Both divisions run the same hand-written retry: after a refusal, the request goes to another model, which caches the whole staff handbook again at write prices. The maintainer wants one fix with no per-cloud branches.

Fallback credit, in beta on the Messages API, bills the part that the first model read from its cache at the read price on the retry. One beta header works for both divisions, because it is listed for every supported platform:

```text
fallback-credit-2026-07-01
```

Send it on the first request and again on the retry, and put the refusal's `fallback_credit_token` on the retry. The retry must repeat the prompt, tools and thinking blocks exactly. Model lists still differ by platform, so confirm each division's models.